Claude in Chrome is built to stop before taking sensitive actions. Anthropic states the rule for its browser extension this way: "Purchases, financial actions, and other one-way doors wait for you." The user is therefore the one who decides whether the extension goes ahead with an action of that kind.